Someone who wants a thorough result rather than a minimal one has to ask for it directly, in Anthropic's view. A bare request such as "Create an analytics dashboard" leaves the model to guess at scope. Following it with "Include as many relevant features and interactions as possible. Go beyond the basics to create a fully-featured implementation." makes the expectation plain. Anthropic uses this pair of prompts to illustrate the technique it calls "Be explicit and clear" in "Best practices for prompt engineering for 2026."